"Pull the key and everything searchable goes dark, right?" A junior developer at a board-game marketplace asks this while learning how the company's Claude Enterprise organization is set up. The company used Claude for months before supplying its own encryption key, known as a customer-managed encryption key or CMEK.

The answer is no for older material. Content indexed for search before the key took effect is encrypted with Anthropic's key, and it stays that way until it's updated or deleted. Revoking the company's key doesn't lock it.

The cutoff is the moment the key took effect, which comes up to a day after the key was added. Chats and project files added or updated after that moment are indexed under the company's key. For an old chat or file, an update or a deletion is what ends its indexed content's stay under Anthropic's key.